**Linking `sdk.lib` for the Zoom Meeting SDK on Windows**

Linking a Visual Studio project against the Zoom Meeting SDK takes two entries: one says where the library is and the other names it. Additional Library Directories needs `$(SolutionDir)SDK\$(PlatformTarget)\lib`, and Additional Dependencies needs `sdk.lib`. A project in which `sdk.lib` is not linked fails to build with the message unresolved external symbol "InitSDK". That error, its cause and the two settings appear in the troubleshooting guidance of the Zoom plugin's Windows reference in Anthropic's knowledge-work-plugins repository.